**Q: I keep hunting for a dedicated "user management API" for Claude Enterprise and coming up empty. We want a script to look after who belongs to the organization and which groups exist. What should I be searching for?**

Search for the Admin API. User management in a Claude Enterprise organization, meaning the handling of its members and groups from code, is done with the Admin API.

Each member holds one Claude Enterprise organization role, such as primary owner, organization owner or user. Groups connect members to custom roles, and they belong to the parent organization, the level that holds a company's linked organizations. Your script first needs a credential such as an Enterprise Admin API key, which manages the organization through the APIs its scopes cover.